A Claude user can be missing the option to share a skill (a package of knowledge and workflows that extends Claude) even after an owner has turned on a sharing toggle in Organization settings > Skills. If the organization uses custom roles, the organization-level toggle is not enough, because the user's own role has to permit sharing too. The organization owner is the person to ask when the option is absent. The role capability that must be enabled is called Share skills with groups.